"We never switched anything on, so can our agents already launch scripts they wrote themselves?" asks an engineer who has just installed self-hosted Claude Managed Agents for a fleet of farm-planning assistants.

They may be able to, because dynamic workflows are on by default. With this beta feature, an agent writes a script that starts many agents, and the server runs it in the background. Leaving the feature on makes sense only if the organization accepts agent-written code that runs outside a sandbox.

Three situations call for adjusting it. The first is a need to limit what one task can spend on model requests. The second is background work that has to be stopped. The third is an organization that doesn't allow code an agent wrote to run outside a sandbox.